**Getting a refused MCP sign-in started in Claude Code**

To get an OAuth sign-in going for a remote MCP server whose address Claude Code can't parse, look at the `url` value in that server's configuration entry. A wrong or absent value needs replacing with the real endpoint of the server. A value written as a `${VAR}` reference needs the environment variable it names to be set. Retry the sign-in, for example with `claude mcp login <name>`, once the address is valid. These steps clear the message `This server's URL is missing or not a valid URL, so sign-in can't start`.